**Doctolib's throughput numbers with Claude Code: what were they, and over what period?**

Two figures headline Anthropic's case study of Doctolib, the European healthcare platform. From January to September 2026, the average Doctolib engineer handled 47% more pull requests. Over those same months, change lead time across Doctolib engineering dropped by 25%. The first number is a per-engineer average, while the second covers the engineering organization as a whole. The case study sums up the result as teams shipping more while each change spends less time waiting.